Keeping Claude Desktop on third-party (3P) logs in a folder takes two additions to the OpenTelemetry Collector's configuration: an exporter definition with a path and rotation, and a mention of that exporter in the logs pipeline. The resulting files identify users and may include content such as prompts, so only the collector's account and the analysts should have access to the folder. Here the file exporter is named `file/claude`:

```yaml
exporters:
  file/claude:
    path: /var/log/claude-otlp/logs.jsonl
    # Without rotation, the collector empties the file each time it starts.
    rotation:
      max_megabytes: 100  # start a new file at this size
      max_backups: 0      # no limit on the number of earlier files
      max_days: <days>    # delete earlier files after this many days
service:
  pipelines:
    logs:
      receivers: [otlp]
      exporters: [file/claude]  # plus your existing exporters
```